Ingrid is writing an asynchronous JavaScript function and wants a failure to be logged usefully while callers can still see what originally went wrong.

The sample `code-standards` skill shows a pattern for this. It is part of `code-quality`, the made-up example Claude Code plugin in plugin-dev's plugin-structure skill (anthropics/claude-plugins-official):

```javascript
async function processData(data) {
  try {
    const result = await transform(data)
    return result
  } catch (error) {
    logger.error('Data processing failed', {
      data: sanitize(data),
      error: error.message,
      stack: error.stack
    })
    throw new DataProcessingError('Failed to process data', { cause: error })
  }
}
```

The awaited call sits inside try/catch. On failure, `logger.error` records `sanitize(data)`, `error.message` and `error.stack`, which gives the log entry context. The function then throws `DataProcessingError`, a specific error type, and keeps the original error through `{ cause: error }`. This puts three of the skill's rules into practice: the error is not swallowed, it is logged with context, and its type is specific.